Consider an engineering group whose skills are files in the same repository as its application code, and which would prefer not to upload them separately for Claude Managed Agents. The platform supports taking skills straight from the codebase. The group places them under `.claude/skills` at the root of the repository, where discovery happens when a session begins. This option is known as skills from a GitHub repository.